**Workspace endpoints in the Claude Tag API: no removal, one setup path**

The Claude Tag API, in beta for Claude Enterprise organizations, offers no endpoint that removes a Slack workspace. Just one endpoint can set a workspace up, meaning give it a Claude Tag settings record: Set Up Slack Channel. Your first such request for a channel in an owned workspace that isn't set up yet sets up the workspace too. The other trigger for such a workspace is Claude's first use in it.